**Q: Why does the protocol template in Anthropic's clinical-trial-protocol skill use FDA's definitions of adverse events, and are there alternatives?**

The NIH/FDA template in the anthropics/healthcare repository uses the FDA definitions of adverse event (AE) and serious adverse event (SAE) because it is meant for phase 2 or 3 studies under an Investigational New Drug (IND) or Investigational Device Exemption (IDE) application. For the AE definition, it notes that some studies may be better served by the OHRP Guidance on Reviewing and Reporting Unanticipated Problems Involving Risks to Subjects or Others and Adverse Events, or by the ICH Good Clinical Practice (GCP) definition. It also warns that IND studies must still report based on 21 CFR 312.32(a), whichever definition the protocol uses.